Saved in an operations runbook is a cURL request that has Claude classify maintenance tickets for an elevator-service firm. It was written for the Messages API, with `model` in the body and the version in a header. The firm is now moving the call to Google's Agent Platform.

A request to Claude Models on Google Cloud (Google managed) is nearly identical, with two main differences. First, the endpoint URL names the model, so the cURL body omits `model`. Second, `anthropic_version` goes in the body and not in a header. It is set to `vertex-2023-10-16` or to API version `2026-10-21`.

The converted body, sent to an endpoint URL ending in `:rawPredict`:

```json
{
  "anthropic_version": "vertex-2023-10-16",
  "max_tokens": 1024,
  "messages": [
    {"role": "user", "content": "Classify this ticket: door will not close on floor 3."}
  ]
}
```